**Where's the unsubscribe link for Claude Academy emails? Can't find one.**

There isn't one. Claude Academy currently sends a single kind of email: a completion notification, which goes out when you earn a completion badge by passing a course's quizzes. That message is a transactional record of your credential, and for that reason it has no unsubscribe option. If you're seeing several messages from Academy, keep in mind that the notification is tied to earning a badge and is the only email the site currently sends.